**Q: I figured preparing for AI at work means the same thing in every career: get more technical. Is that right?**

Not for every role. Claude Academy's career planning guide ties the skills to how AI is used in the job. Roles heavy on augmentation, where people collaborate with AI as a thinking partner, require strong judgment and creative direction. Automation-focused work, where routine tasks are delegated to AI entirely, demands technical fluency in managing AI systems.

So the technical route fits automation-focused work, while augmentation-heavy roles call for the other set. To see which pattern applies to your target occupation, look it up in the job explorer of the Anthropic Economic Index, then ask Claude which skills will matter most.